A consultant must brief a mixed room: an app developer, a company's head of IT and an office worker who has never written code. All three want to know what a shared way of linking AI to tools offers them personally.

Anthropic positions the Model Context Protocol (MCP), its open standard for connecting language models to external systems, for exactly these three audiences. Developers get a standardized way to build integrations once and have them work with any compatible AI. Enterprises gain secure, IT-controlled AI connectivity that scales across their organization. Consumers can connect their favorite tools to AI instantly, with no technical knowledge required, which makes it easier to automate tasks and avoid copying and pasting across tabs.